**My Python status line script is root-owned and Claude Desktop accepts it. That means users can't tamper with what runs, right?**

Not yet. Claude Desktop on 3P does not check the interpreter named on the `#!` line of a `sessionStatusLine` script (the setting, available since 4.4212.0, that runs a program and shows its output above the message box). You have to keep that interpreter out of users' reach as well as the script.

An interpreter can also load code from the user's folders. To deal with that, start Python isolated, for example with this first line:

```
#!/usr/bin/python3 -I
```

The alternative is to use a compiled program in place of the script.